Short on time before case rounds, a student proposes to check only the bracketed passages in a status summary and accept the rest. His professor objects. The README of the Claude for Law School Clinics plugin sides with the professor: "Trust the flags more than the absence of flags." The plugin's skills insert inline flags such as `[VERIFY: claim — check source]` where something needs checking, and those are reliable signals of work to do. A sentence without a flag means only that the skill is confident. It does not mean that the student or the attorney may skip verification. According to the README, ABA Formal Opinion 512, the ethics opinion on lawyers' use of generative AI, requires verification regardless. The student must check the unflagged statements as well.